A brewery's batch-tracking agent on Claude Opus 5.5 has a "just explain it" button, which should produce an answer without touching tank sensors. The developer's first version sends an empty tool list for that request.

Because Claude Opus 5.5 has preserved thinking, that shortcut damages the conversation. The `tools` array comes ahead of all the thinking, so adding, removing, or changing a tool there invalidates the thinking already present, and the request can get a 400 error from the prefix check. Rewording a single sentence of a tool description counts as a change. Deferred tools are the exception.

The Claude API has a switch for one request. The button sends the same `tools` as always, plus:

```json
{ "tool_choice": { "type": "none" } }
```

Tools are off for that request, and the array preceding the thinking is identical to before.